Five levels express how hard Claude works on each inference call for a Managed Agents agent on Amazon Bedrock: `low`, `medium`, `high`, `xhigh` and `max`. An agent saved without a level gets its model's default at save time, so a value always exists. The Anthropic Terraform provider's `anthropic_beta_bedrock_agent` data source reports it as `model.effort`, next to `inference_geo`, `speed` and `id`, the last of which names the model powering the agent.

```hcl
data "anthropic_beta_bedrock_agent" "lookup" {
  agent_id = "<agent ID>"
}

output "effort" {
  value = data.anthropic_beta_bedrock_agent.lookup.model.effort
}
```